Amazon Bedrock (`bedrock-mantle`), Claude Platform on AWS and Microsoft Foundry list Claude models from before the 4.6 generation by an ID without the date. This differs from the Claude API, where the model ID for such a model includes a snapshot date, as in `claude-haiku-4-5-20251001`. Each of the three platforms has its own model table, and that table gives the ID to use there.